A ferry operator runs a timetable assistant, and its engineer is writing a monthly routine for reviewing who has taken on the IAM roles tied to its storage bucket. Her draft says to open CloudTrail in the bucket's own region.

That step needs correcting. For an Amazon S3 bucket used with Enterprise Frontier Safeguards (EFS, in beta) on Claude Platform on AWS, the place to look is **Event history** in AWS CloudTrail in `us-east-2`, even if the bucket is in another region.

There she should examine the `AssumeRole` calls into the IAM roles that her setup created. Every one should come from the Anthropic AWS account that the setup file named, which is `804820989669` in the Claude Console's setup files. If she finds a different caller, she should contact the Anthropic account team. Logging reads, writes and deletes of objects is a separate step.